**Why a program can read `null` on a user profile**

A `null` in place of a program on a Claude API user profile does not by itself show that the profile has no status in that program. That is one cause, but the same value appears when the calling organization lacks the entitlement to read programs, and when the particular response leaves the program unreported. All programs are reported when the profile is retrieved:

```
GET /v1/user_profiles/{user_profile_id}
```

Programs are sets of capabilities or exemptions approved by Anthropic, and these rules belong to the `UserProfilePrograms` object.